An identity administrator at a publishing house, Leila, has inherited an Anthropic organization with many access groups. She wants to tell which ones a colleague made by hand and which arrived from the company's identity provider.

The `source_type` attribute answers this. It is a String on each entry in `items` of the `anthropic_rbac_groups` data source in the Anthropic Terraform provider (public beta), and it records how an RBAC Group was created. Two values are available: `"direct"` for groups created directly, for example in the organization's admin settings, and `"scim"` for groups provisioned by the identity provider. Leila can filter on it:

```hcl
data "anthropic_rbac_groups" "all" {}

output "provisioned_groups" {
  value = [for g in data.anthropic_rbac_groups.all.items : g.id if g.source_type == "scim"]
}
```

Swapping in `"direct"` gives her the other set.